`stream: true` turns on streaming for the tool runner in Claude's TypeScript SDK. The tool runner, currently in beta, runs tools when Claude requests them and manages the conversation. Add the property to the object passed to `client.beta.messages.toolRunner()`, and each iteration gives you a `BetaMessageStream`. In this snippet `calculateSumTool` is a tool defined earlier in your program:

```typescript
const client = new Anthropic();
const runner = client.beta.messages.toolRunner({
  model: "claude-opus-5-6",
  max_tokens: 1024,
  messages: [{ role: "user", content: "What is 15 + 27?" }],
  tools: [calculateSumTool],
  stream: true
});
```